# Lookup table: Connectors API or Activity Feed for a connector-request question?

Two places hold information about members' connector requests in Claude Enterprise. The Admin API's Connectors API describes requests and blocks. It is in beta, is unavailable with HIPAA readiness enabled, and needs the `anthropic-beta: ce-connectors-2026-09-16` header. The Activity Feed records events. Paths below start with `/v1/organizations`.

| Question | Where to look | Limit |
| --- | --- | --- |
| Which connectors have members asked for? | `GET /connector_requests` | One entry per connector; current members only |
| Is a given request settled, and by whom? | `GET /connector_requests/{directory_connector_id}` | Status is `pending`, `approved` or `denied` |
| How often was it asked for? | `GET /connector_requests/{directory_connector_id}/requesters` | One entry per ask by a current member |
| Which connectors can't be requested? | `GET /connector_request_blocks`, or add `/{directory_connector_id}` | |
| Did this member submit a request in claude.ai? | Feed: `admin_request_created` | The connector isn't named |
| Did an owner approve in claude.ai? | Feed: `mcp_server_created` | Also logged when a key's approval adds the connector |
| Who read the request list? | Neither | Reads log nothing |

Notes:

- `{directory_connector_id}` means the `directory_connector.id` on a request or block. A connector's own `id` is a different value.
- In `admin_request_created`, the member is the actor and `request_type` equals `enable_connector`.
- An owner's approval consists of adding the connector, so there's normally no accompanying `admin_connector_request_resolved`.
- The silence about reads extends almost fully to the Plugins API, where the feed can capture only `claude_plugin_archive_accessed`, a download of plugin files from a member's personal marketplace.

A Compliance Access Key with `read:compliance_org_data` can make the API calls while the Compliance API is on.